`anthropic_beta_tunnel`, the Anthropic Terraform provider's resource for MCP tunnels into private networks, supports import. The `terraform import` command takes the resource address and the ID of the existing tunnel:

```shell
terraform import anthropic_beta_tunnel.example_beta_tunnel '<tunnel_id>'
```

Here `example_beta_tunnel` is an example resource name, and `<tunnel_id>` is a placeholder for the real tunnel ID, which is prefixed with `tnl_`.